Tomasz is about to hand Claude a stream of tasks on a weather dashboard. Most of them only install ordinary packages, but the integration tests call an outside forecast API with a key. He wonders what needs preparing.

The place to look is the cloud environment of his Claude Code project (Projects are in public beta on Pro, Max, Ultra, Team, and Enterprise plans). Cloud threads, the worker sessions a project runs in the cloud, get their network access, environment variables, network secrets and installed tools from that environment.

The default environment already reaches common package registries, so the package installs need no attention. It needs checking only when the work requires other domains, a secret, or a tool that isn't preinstalled. Tomasz's tests need both another domain and a secret, so he checks the environment before creating the project.